Version 2.1.314 is the earliest Claude Code release that supports blocking file-tool writes outside the working directories, and later versions support it too. An organization that wants Write, Edit, and NotebookEdit kept inside the project can use managed settings to deploy the restriction. The setting to deploy, which carries that version requirement, is:

```
permissions.blockWritesOutsideWorkingDirectories
```